**Comparison: How US State, Irish and UK Regulators Publish**

Regulators with similar roles publish in different ways. The table draws on the source catalog of reg-feed-watcher, a skill in the regulatory-legal plugin of Anthropic's claude-for-legal repository, whose URLs were verified as of May 2026. AG means Attorney General.

| Regulator | What it covers | Channel |
|---|---|---|
| California AG | Press releases, CCPA enforcement, multistate actions | RSS at `https://oag.ca.gov/news/feed/729/oag.ca.gov`, no authentication |
| California Privacy Protection Agency (CPPA) | CCPA regulations, enforcement, advisories | HTML at `https://cppa.ca.gov/announcements/` |
| Virginia AG | Press releases, VCDPA oversight | HTML |
| Colorado AG | Press releases, Colorado Privacy Act rulemaking | HTML |
| New York Department of Financial Services (NYDFS) | Enforcement, regulations, cybersecurity (Part 500) | HTML |
| DPC (Ireland) | Inquiries, decisions, guidance | HTML at `https://www.dataprotection.ie/en/news-media/latest-news` |
| ICO (UK) | Enforcement, guidance, news, consultations | Multiple RSS feeds at `https://ico.org.uk/global/rss-feeds/` |
| FCA (UK) | Financial services rules, enforcement, warnings | Email, plus `https://www.fca.org.uk/news/rss.xml` marked "verify" |

The two California entries differ. No direct RSS URL was located for the CPPA, so its email list is the primary channel, and the catalog suggests page monitoring or manual entry. Colorado's privacy rulemaking is also published via the SOS.

In the UK, the ICO splits its feeds into news, enforcement actions and blog, while the FCA's supported channel is email alerts, with RSS offered historically. Ireland's DPC has no located public RSS, yet the catalog calls it the lead data protection authority for most US tech firms and critical for GDPR enforcement against US companies, and so worth a change-detection or email subscription.